**I thought the HIPAA configuration never reached Claude Code cloud sessions. A colleague mentioned a "unified" version. Is that real, and would it show up in our compliance logs?**

It is real. The unified HIPAA configuration extends the HIPAA configuration to unified Claude, Claude Code cloud sessions and other cloud features. When it is enabled for an organization, the Compliance API activity feed (`GET /v1/compliance/activities`) records an activity of type `org_hipaa_full_configuration_enabled`. Note that the type name says "full" rather than "unified", so searching for the word "unified" among the type names will miss it. You can filter for it directly:

```
GET /v1/compliance/activities?activity_types[]=org_hipaa_full_configuration_enabled
```